**Liability from errors in Claude-generated legal summaries**

An error in a Claude-generated summary of a legal document could lead to legal liability, either for the organization running the system or for its clients. Developers moving a summarization prompt into production should understand what such mistakes imply legally. Readers also need to be told that AI wrote the summary and that it should be reviewed by a legal professional. The means of telling them is a disclaimer or legal notice provided with the summaries.